When a build goes red because of a broken browser test, or a Playwright, Cypress, Kane CLI, UI or end-to-end test is failing or flaky, a user may ask the coding agent to fix, debug or triage it. The Kane CLI Agent Tests plugin reserves one skill for those requests only, and that skill's opening step is to classify the failure. Its name is `kane-failure-triage`.